**Q: I want Claude to call my own backend functions and a couple of outside APIs. Which bit of the Google Cloud course on Claude Academy handles that?**

What you're describing is called tool use, and it's taught in "Tool use with Claude", a section of the Claude Academy course "Claude on Google Cloud". There you learn to extend Claude with custom tools and functions so that it can interact with external functions and APIs. Four topics are covered: function calling, multi-turn tool interactions, batch tool calling and built-in utilities. Function calling is the topic closest to your backend use case, and you practice these topics by building apps with them. Python proficiency and basic JSON handling are prerequisites for the course.